**Anatomy of a secrets file entry**

A secrets file entry for Claude Code's self-hosted Agent Proxy is keyed by an id of up to 256 characters, drawn from letters, digits, `.`, `_`, and `-`. Under the id, `material` names where the value comes from, and `allowed_hosts` names where it may go.

```yaml
example-api-token:
  material: file:/etc/agent-proxy/secrets/example-api-token
  allowed_hosts: [api.example.com]
```

With this entry, the proxy sends an API token read from a file to `api.example.com`.